Some weeks a private equity associate needs a fresh memo drafted, and other weeks he needs an existing one revised. He wants one set of instructions for Claude that handles both jobs without mixing their steps.

The workflow patterns reference of the skill-creator skill, in Anthropic's anthropics/financial-services repository, shows a conditional workflow, the pattern for tasks with branching logic, built on this same split:

```markdown
1. Determine the modification type:
   **Creating new content?** → Follow "Creation workflow" below
   **Editing existing content?** → Follow "Editing workflow" below

2. Creation workflow: [steps]
3. Editing workflow: [steps]
```

Step 1 is the decision point: it determines the modification type and routes new content to "Creation workflow" and existing content to "Editing workflow". Each branch then appears below as its own numbered item. The associate would replace each `[steps]` placeholder with his own drafting or revising steps.